The builder of a product-manual Q&A tool caches long manuals, and his spreadsheet of raw input tokens never matches how fast the company's existing Priority Tier commitment drains. Priority Tier is the prioritized capacity on the Claude API, a legacy offering no longer sold, and it counts tokens at weighted burndown rates that reflect the relative pricing of each token type.

Against input capacity, a cache read counts as 0.1 tokens per token. A cache write counts as 1.25 tokens per token with a 5-minute TTL (cache lifetime), or 2.00 with a 1-hour TTL. Ordinary input and output tokens count as 1 token each; US-only inference on Claude 4.6 and later models counts 1.1. Writing 10,000 tokens with a 1-hour TTL thus draws 20,000 tokens of capacity, while reading them back draws 1,000.